# Planning memo: costing a nightly video-render agent

**To:** the platform team
**About:** a Claude Managed Agents session with async tools, in which the agent starts scripts whose tool calls run while it keeps working

**Where the render runs.** A render takes about 20 minutes. `bash` allows roughly 5 minutes, and a custom tool served through `EnvironmentWorker` or the session tool runner gets 325 seconds. We will answer a custom `render` tool from our own code without either helper, because such a call has no time limit.

**What we pay for while waiting.** Runtime accrues whenever the session is `running`, even if the agent is merely waiting for a script or a server-run call. A call that waits on us adds no runtime once nothing else runs and the session is idle. One leak to watch: a refusal or error can stop the agent and leave scripts open. They accrue runtime while working, and possibly while the server has paused them because the agent has a lot of unread output. A `user.interrupt` ends them.

**The cap.** We must pass `budget` at creation, since it can't be added afterwards. The amount is in cents, so "500" is $5. Plan for some overshoot: the budget blocks new calls, yet open scripts and their open calls can go on, and any call we allow still runs, so the list cost can exceed the cap.

**If the cap hits mid-render.** The server ends any script that makes another call after its first budget error, along with scripts paused over unread output. To keep them, we raise or remove the budget before any open call on their thread gets a result. For `render`, that means before we send its result. On a thread where only MCP Tasks run, the server cancels them and ends their scripts.